A new hire at a company on Claude Enterprise needs the travel expense rules but has no idea which file holds them. If an administrator has enabled Google Docs cataloging, he does not need to name a file. According to Anthropic's April 15, 2025 announcement, cataloging uses secure retrieval augmented generation techniques, an approach in which relevant material is retrieved and used to produce the answer. This lets Claude search across the organization's documents without the user specifying exact files. Anthropic describes the feature as having enterprise-grade security that keeps data within the organization's control, and says Claude maintains the confidentiality of the organization's knowledge while delivering precise answers.